Shoppers at a used-bike marketplace can start chatting as guests and sign in later. Once they sign in, the backend begins attaching an identifier for the person, and the very next turn returns a 404.

The chat runs on a message thread, a Messages API beta (header `message-threads-2026-08-12`) made of one create request followed by continue requests. A continue request that adds, changes or leaves out a `passthrough` user profile ID, compared with the create request, gets the error code `thread_not_found`. The rule is to send the same ID on all requests of a thread or on none of them.

When the mismatch is accidental, such as a code path that attached the wrong ID, the better response is to correct the ID and retry the continue request. Replaying the full conversation in a new create request can lose earlier thinking blocks.